**Q: If my Claude Code mod lets a tool run, looks at the output, and then returns `deny`, that rolls the action back, doesn't it?**

It doesn't. Returning `{ deny: reason }` after `await next(e)` in a `tool.call` hook withholds the result: Claude reads your reason in place of what `next` returned. If the tool ran, the deny only keeps its result from Claude and undoes nothing the tool did.

```javascript
on('tool.call', { tool: 'Bash' }, async ($, e, next) => {
  await next(e)
  return { deny: 'Continue without this output.' }
})
```

When the tool ran and succeeded, your reason follows a note such as `Bash ran, and a plugin withheld its result:`. To stop the action from happening at all, return `deny` without calling `next`.